**I only fixed a typo in a tool description. Surely Claude's cache is smart enough to see it's basically the same?**

It isn't a similarity match. Prompt caching, which lets Claude reuse content it has already processed, works only on identical content. Changing even a single character in a tool schema description, a system prompt or any other cached content invalidates that cache entry.

After your typo fix, Claude treats the content as completely new and creates a fresh cache entry. You will see `cache_creation_input_tokens` in the response's usage field for that write, and later requests with the corrected, unchanged text can read from the new entry. Because of this sensitivity, stable tool schemas and system prompts are good caching candidates, and frequently changing content is not.